A caterer's planning assistant logs the effective settings of each calendar action at startup. The developer has switched off searching and asked for all descriptions to be held back, and now needs to know what the log should print.

The settings live in an `mcp_toolset`, which configures a remote Model Context Protocol (MCP) server's tools in the Messages API's beta MCP connector:

```json
{
  "type": "mcp_toolset",
  "mcp_server_name": "google-calendar-mcp",
  "default_config": {"defer_loading": true},
  "configs": {"search_events": {"enabled": false}}
}
```

Values in `configs` outrank `default_config`, which outranks the system defaults. The line for `search_events` should read `enabled: false`, taken from `configs`, and `defer_loading: true`, taken from `default_config` because its own entry is silent on that field. For every other tool, `enabled: true` comes from the system default and `defer_loading: true` from `default_config`. A deferred tool's description isn't sent to the model initially; the option is used with the tool search tool.